`/v1/organizations/plugins/{plugin_id}` addresses a single plugin in the Claude Enterprise Plugins API, and three methods work on it:

```http
GET /v1/organizations/plugins/{plugin_id}
POST /v1/organizations/plugins/{plugin_id}
DELETE /v1/organizations/plugins/{plugin_id}
```

`GET` looks the plugin up. `POST` chooses the version that members are served, which covers both rolling back and promoting. `DELETE` deletes the plugin.